**Q: We want developers on our third-party Claude Desktop deployment to run Code sessions only on remote machines, never on their laptops. How?**

Use `disableDesktopLocalSessions`, a setting that goes in Claude Code's `managed-settings.json` file. Claude Desktop v1.37937.0 (2026-08-25) added it for third-party (3P) deployments. It turns off Code sessions that run on the device itself, which leaves the Code tab offering only remote environments such as SSH.

Developers still see a Local entry in the environment menu, but it is greyed out and carries the explanation "Disabled by your organization", so they can tell that the restriction comes from your policy.